**Q: I've been treating `body_length` on Claude Code's request body events as a byte count across all our machines. Safe assumption?**

Not unless they all use the same mode. On the `claude_code.api_request_body` OpenTelemetry event, `body_length` is the length of the request body before any truncation, but its unit depends on how `OTEL_LOG_RAW_API_BODIES` is set:

- File mode, `OTEL_LOG_RAW_API_BODIES=file:<dir>`: UTF-8 bytes.
- Inline mode, `OTEL_LOG_RAW_API_BODIES=1`: UTF-16 code units.

If some machines log inline and others log to files, separate them before comparing or summing lengths. In inline mode, the number still describes the full body even when the `body` attribute itself was truncated.